**Q: I set `cache_control` on my Claude API calls and the system prompt looks the same every time, yet I never get a cache hit. What's the usual culprit?**

Look for something dynamic in the system prompt or a tool description. A timestamp, a request ID or a user name is the most common way to break the Claude API prompt cache, which only reuses a prefix that hasn't changed. This Python line is enough to do it:

```python
stamped = f"Current adjuster session started: {datetime.now().isoformat()}\n\n" + SYSTEM_PROMPT
```

The prefix may look identical to you, but the cache key differs on every call, so cache reads stay at zero. Remove the changing value from the prefix and send it in the user turn.